**From 93,000 tokens to about 13,000**

About 13,000 tokens of context, down from 93,000, is what one Claude Code command consumes in the terminal following the 2.1.326 release. The command is `/update-config`. Anthropic paired that reduction with a shorter response to failed changes, so that when a settings edit is rejected, only the changed settings are quoted back.